**Q: Writing an internal explainer on how the Claude API validates thinking blocks we send back. I have "step 1: compare the history, step 2: look at the model." Correct?**

Swap the two steps. When a request replays a `thinking` block (preserved thinking), the Claude API begins with the model check, which asks whether the model now handling the request reads blocks from the model that produced this one. Only after that does it run the prefix check, which asks whether the conversation before the block is unchanged.

Your explainer should also keep the two questions separate. The `model` field isn't part of the conversation record, so a change of model concerns the first check and never fails the second by itself.